The firewall request form at a vending-machine restocking company has three columns: destination, port and protocol. A developer must fill it in before Claude can use the stock-level MCP server in their Kubernetes cluster, and her draft lists only HTTPS.

That draft is incomplete. She is installing MCP tunnels on Claude Platform, a research preview available on request, with the Anthropic Helm chart. The cluster needs outbound connectivity to two destinations:

| Destination | Port | Protocol |
| --- | --- | --- |
| `api.anthropic.com` | 443 | TCP |
| Tunnel edge | 7844 | TCP and UDP |

The second row calls for both protocols, so a rule opening 7844 for TCP alone does not meet the requirement. She submits both rows as outbound rules from the cluster and gets them approved before running `helm install`.